Daniel, a platform engineer, looks after repositories in several places: most on GitHub.com, some on a GitHub Enterprise Server. He needs to work out which of them can take an AI security check.

The Claude Security GitHub Action, part of the Claude Security plugin for Claude Code, works only on GitHub-hosted Linux runners on GitHub.com. GHE.com (data residency) and GitHub Enterprise Server are not supported, so Daniel's server-hosted repositories are out. The sample workflow pins the runner:

```yaml
runs-on: ubuntu-24.04 # Keep this: only GitHub-hosted Linux runners work.
```

Further limits apply to the GitHub.com repositories. Scanning in a merge queue is not supported, and neither is scanning on push events. By default, a pull request from a fork fails the job, which matters for any of Daniel's repositories that take outside contributions.